An IT director at a city utility is planning his team's workload for the coming years. He asks whether the flow of security reports and vendor fixes will stay near today's level or whether he should prepare for something heavier.

Anthropic's second recommendation in "Preparing your security program for AI-accelerated offense" is to prepare to handle a much higher volume of vulnerability reports. At the time of the post, Anthropic expected that over approximately the next two years, the processes organizations use to receive, prioritize and fix vulnerabilities would come under far more pressure than before.

That expectation applies both to an organization's own code and to software bought from vendors. Anthropic's advice is that the Vulnerability Management process should plan for many more patches, from vendors and from upstream, so the director should size his plans for the heavier load.